**Q: Is there a way to make Claude Desktop look for new versions on releases.claude.com?**

There is a managed configuration key for exactly that: `updateViaUpdatesHost`. It is a boolean that has the app check for updates on releases.claude.com, and it was added in Claude Desktop v1.26832.0 on 2026-08-06.

Deploy it under that name if you use MDM, meaning a plist or the registry. For a local configuration file or bootstrap remote configuration, the JSON path is `autoUpdate.viaUpdatesHost`:

```json
{
  "autoUpdate": {
    "viaUpdatesHost": "<boolean>"
  }
}
```